Multiplayer AI makes requests to AI visible across the team. Claude Academy's course "Building effective human-agent teams" gives two examples: someone asks AI to summarize the decisions from a meeting, or someone asks it to update the calendar. In a multiplayer setup, where humans and agents work together in a shared space, every human and every agent in that space can see it. Under single-player AI, where each person uses AI alone, information like this can easily stay siloed.